Tidy transcripts matter to the developer of a genealogy research helper. Before saving Claude's reply to the conversation history, her loop trims whitespace, drops everything the user never sees, and merges the remaining pieces into one string. That cleaned version is what goes back to the Claude API on the next turn.

When the helper migrates to current Claude models, the cleanup should not touch what is sent back. The loop should be append-only: each assistant turn joins the history in precisely the form the API returned, and its thinking blocks, which hold Claude's reasoning, are passed back unchanged.

The rule matters most on models with preserved thinking. There, editing earlier messages invalidates every later thinking block, and the request can get a 400 error. She can still clean a separate copy for display.